A switch from retrieval-augmented generation (RAG) to an agentic architecture, made about a year before Anthropic's case study, is what gave one legal platform's workflows their autonomy. In that system, each incoming document is classified by Claude, matched to the right workflow, extracted, and built into the chronology and the drafts that follow from it. Lawyers then chat with their cases directly in the product. The platform is Eve Legal, built for plaintiff-side law firms.